**Client changes in Anthropic Java SDK 2.12.0**

Anthropic Java SDK 2.12.0 (2026-01-29) made four changes to the client. It added support for Anthropic models on Microsoft Foundry, it allowed the dispatcher executor service to be configured, it introduced the `HttpRequest#url()` method, and it started sending the `X-Stainless-Kotlin-Version` header. In the `HttpRequest#url()` notation, `url()` is a method of the `HttpRequest` class.

```java
// request is an HttpRequest
var url = request.url();
```